Devon leads a small on-call team that would like to say "close that one out" in chat and have Claude handle the alert, instead of switching to PagerDuty each time.

Claude Tag's PagerDuty connector can support this, but only with a read-write API key. The usual credential is a general-access read-only key, which lets Claude read incidents and schedules. A read-write key also lets Claude acknowledge and resolve incidents.

That extra power comes with a condition: an admin who uses a read-write key should turn the connector on only in a private incident channel. Devon needs to plan for this before saving, because the first credential added for a service from the **Claude's connectors** tab is on in every workspace and channel as soon as it is saved.